Comparing the configured workspace ID with the value in the Claude Console, then confirming the project ID and model ID, is the fix path for one kind of rejected request in Claude Desktop on 3P. It applies to Claude Models on Google Cloud (Anthropic managed), the Anthropic-run Claude API billed through Google Cloud. Opening the Claude Console takes a role such as `roles/claude.admin`, so someone with that role may need to supply the ID. These checks belong to HTTP 400 errors, such as `Invalid workspace ID`.